**Q: The cash flow tab always trips me up because so many lines look like totals. What gets bolded there under Anthropic's 3-statement-model skill?**

The formatting reference of the 3-statement-model skill, in the GitHub repository anthropics/financial-services, lists six bold rows for the Cash Flow Statement tab:

- Cash Generated from Operations Before Working Capital Changes
- Total Working Capital Changes
- Net Cash Generated from Operations
- Net Cash Flow from Investing Activities
- Net Cash Flow from Financing Activities
- Closing Cash Balance

The bold font goes on the numerical values of these rows, to set aggregated figures apart from individual line items. The reference calls its list non-exhaustive, so another row that represents a total, subtotal or summary calculation is also bold.